**1M token context window in Claude Cowork**

Claude Cowork on paid plans (Pro, Max, Ultra, Team, Enterprise) provides a 1M token context window, the amount of content a model can take in, for Claude Fable 5.2, Claude Fable 5.1, Claude Fable 5, Claude Opus 5.5, Claude Opus 5, Claude Opus 4.8, Claude Opus 4.7, Claude Sonnet 5.5 and Claude Sonnet 5. One caveat concerns Claude Sonnet 5: in Claude Cowork it automatically compacts the conversation at 500K tokens, even though its window is 1M.